An online course platform wants Claude to draft a whole multi-week curriculum in one go. The developer raises `max_tokens` far above its usual value, keeps the ordinary non-streaming call and waits. Some drafts arrive, while others end in a timeout with nothing returned.

A large `max_tokens` on a non-streaming Claude API request is risky. While the client waits, the connection can sit idle, and some networks drop idle connections after a period that varies. The request can then fail or time out without any response from Anthropic.

For long-running requests, particularly those over 10 minutes, the recommended choices are the streaming Messages API and the Message Batches API. The course platform should move curriculum generation to one of the two and stop pairing a large `max_tokens` with a plain call.